`spiffe://<trust-domain>/<path>` is the form of a SPIFFE ID, the identity URI that SPIFFE gives each workload. The URI is stable. SPIRE, the open-source reference implementation of SPIFFE, issues it on demand through the Workload API as a JWT-SVID. That credential is an ordinary signed JSON Web Token (JWT), and it is what the workload uses to federate with the Claude API through Anthropic's Workload Identity Federation.